Claude can already look up court availability at a tennis club's booking service, which needs no key, but its attempts to submit a hold are refused. The club's developer wants submissions to work for the same host.

The cause is a default. An allow entry in a Claude Tag Bundle permits only `GET`, `HEAD`, and `OPTIONS` on port 443 unless told otherwise, and unmatched requests to the host are refused. With the Claude Tag API (beta, Claude Enterprise organizations only) and a key that has `write:claude_tag`, this Python update adds `POST`:

```python
client = anthropic.Anthropic()

domain = client.beta.organization.claude_tag.bundles.domains.update(
    "apr_01Tk7mWb4XcQ9dF2yLs8Vn3e",
    bundle_id="capp_011CZkZjLP1cWxj5EtMmdgbq",
    match={"methods": ["GET", "HEAD", "OPTIONS", "POST"]},
)

print(domain.match.methods)
```

The hosts aren't in the request, so they stay as they were. All four methods are listed because the new list replaces the old one, and the printed output shows the result.